A genealogy app has a lead agent that passes translation of old parish letters to a second agent. Users can watch the lead agent's summary form on screen, but the translation never appears while it is being written, even though live text is switched on.

In Claude Managed Agents (beta, header `managed-agents-2026-04-01`), live text comes from event deltas, which are best-effort previews of a response still being generated. A connection previews only the thread it reads. The session-level stream previews the primary thread, and a child thread's previews are never cross-posted to it. To show the translation live, open the subagent's own thread stream and opt in on that connection:

```text
GET /v1/sessions/{session_id}/threads/{thread_id}/stream?event_deltas%5B%5D=agent.message
```

`GET /v1/sessions/{session_id}/threads` lists the threads. When the buffered `agent.message` arrives on that stream, it replaces the preview as the authoritative translation.